To let a Model Context Protocol (MCP) server process every request independently, the step that creates state at the start of a connection has to go. Dropping that initialization handshake in favor of separate stateless mechanisms was expected to make server logic simpler and deployments more robust and scalable. The proposal that put this forward, making stateless MCP the default, was SEP-2575, created on 2025-06-18; the current MCP specification, not the SEP, holds the authoritative requirements.